**Comparison: four components that an enterprise agent depends on**

In "Don't let infrastructure slow down your agent build" (December 14, 2026), Anthropic's Alexander Bricken lists requests to make in the first week of an agent project. Four are technical components. An MCP gateway is one authenticated endpoint in front of the MCP servers through which an agent reaches company systems. An agent runtime is where the agent runs. An observability platform stores transcripts, which record each tool call, its result and the agent's next decision. An evaluation harness runs test cases against the agent and scores the results.

| Component | What to ask for | Usual owner | What can slow it down |
|---|---|---|---|
| MCP gateway | One endpoint for all systems, with a separate service identity and route for evals and for production | Platform, security | Designing authentication; opening a network path to private systems |
| Agent runtime | A place to run the agent (usually a sandboxed container), the agent harness, and the infrastructure that starts and manages runs | Platform, security | Security review of the sandbox and its outbound network access |
| Observability platform | Approved transcript storage, a policy on who can see transcripts and how long they're kept, and a place to host the platform | Compliance, platform | Deciding how sensitive the transcripts are; getting approval to deploy |
| Evaluation harness | A named engineer with time to build the runner and the first graders | The team building the agent | Lack of dedicated engineering bandwidth |

The gateway and the runtime share the same usual owners, platform and security. Observability pairs platform with compliance instead. The harness differs from the other three in that the request is for a person's time, and the owner is the team building the agent.